**In Go I looked for issuers directly on `client.Organization` and came up empty. Am I missing a level?**

You are. The Anthropic SDKs nest Workload Identity Federation (WIF) issuers and rules under a `federation` namespace. An issuer registers an OIDC identity provider with your Claude organization, and a rule binds an issuer to a service account. Go shares its accessors with C#: `client.Organization.Federation.Issuers` and `client.Organization.Federation.Rules`.

Java and Rust express the same path as method calls, `client.organization().federation().issuers()` and `client.organization().federation().rules()`. PHP writes `$client->organization->federation->issuers` and `$client->organization->federation->rules`. Service accounts are different and skip that level, so in Go they sit at `client.Organization.ServiceAccounts`. These Admin API calls require an `org:admin` OAuth access token.